**Which npm packages set up OpenTelemetry for the Anthropic TypeScript SDK?**

*I've got a TypeScript service calling Claude and I'd like spans for its requests. Is updating the Anthropic package enough, or is there more to add?*

That depends on whether your service already uses the OpenTelemetry SDK. In every case, bring the Anthropic TypeScript SDK to its latest version:

```bash
npm install @anthropic-ai/sdk@latest
```

If OpenTelemetry's SDK is already in use, that's the only install. If it isn't, add four OpenTelemetry packages, which set you up with the SDK and a console exporter for printing spans:

```bash
npm install @opentelemetry/api @opentelemetry/sdk-trace @opentelemetry/context-async-hooks @opentelemetry/core
```

With the packages in place, your application registers a tracer provider, the OpenTelemetry object that creates spans and passes them to the exporter, and the Anthropic SDK uses it.